**Q: What does the Common Room roi-attribution skill propose for "sourced" versus "influenced"?**

It proposes a definition template that the user confirms or edits. The relevant lines are:

```yaml
match: Account domain (cf_…) = action's company domain, else contact email domain
sourced_actions: recordsAddedToSep to [sequence destinations]   # and/or tasksMarkedDone
influenced_actions: [contactsResearched, recordsActioned]
timing: { sourced: first sourced action before opp created, within 90 days;
          influenced: any action before close }
```

Matching compares the Account domain with the action's company domain, falling back to the contact email domain. Sourced actions are `recordsAddedToSep` to sequence destinations and/or `tasksMarkedDone`, and influenced actions are `contactsResearched` and `recordsActioned`. An opportunity counts as sourced when the first sourced action came before its creation, within 90 days, and as influenced when any action came before close.